**Q: I'm lining up our exports for Claude for Manufacturing. Apart from the consolidated dataset, what does `daily-production-report` read?**

Beyond the consolidated dataset from `data-consolidate`, its inputs include:

- The production plan, as a CSV or XLSX planning export to the M365 folder.
- Actual good and scrap output, as a CSV or XLSX export from the MES (manufacturing execution system) to the M365 folder.
- Downtime events with reason codes, as a CSV export from the MES or historian.
- New diagnoses from the `breakdown-diagnosis` skill.
- Stored day history from `morning-plant-pulse`, but only inside Chain 3, the plugin's chain that runs the report overnight.

Thresholds for OEE (overall equipment effectiveness) are optional. If the plant profile has no `OEE thresholds` line, defaults apply and are labelled not confirmed.